Two services at a webcomic publisher list the same uploaded page scans on the Claude API and get differently shaped answers. The newer service sees expiry times and pages through its results. The older one does not see those fields.

A leftover header explains the mismatch. The Files API (`/v1/files`) left beta on the Claude API on August 19, 2026, and `files-api-2025-04-14` was no longer required, yet it still selected the response format. Requests that sent it kept working and returned the previous format.

Requests without it used the current format. An upload could set `expires_in_seconds`, file objects reported `expires_at`, and listing files supported `page` and `next_page` pagination plus an `ids[]` filter.

To align the services, the developer removes the header from the older one and updates its response parsing in the same change, since the format switches with the header. The guide "Migrate from `files-api-2025-04-14`" covers the move.